**Builders everywhere. Couldn't these just be data classes?**

*Coming from a codebase full of compact value types, I expected the Anthropic Java SDK to model Claude API objects the same way. Is this just legacy style?*

It is a deliberate compatibility choice. Adding a new field to a data class is not backwards compatible, which means that code written against the old version of the class can break. Had the Anthropic Java SDK used data classes, each field added to a class would amount to a breaking change for its users. The SDK is designed to avoid that, so it leaves data classes out. For creating requests, it uses the builder pattern, as in `MessageCreateParams.builder()`.